Request assembly in the commerce-agents Messages API runtime happens at three rates. The static text and the tool list (`_tools`) are built once for each process. The context message carrying per-request data is appended once for each turn. `build_request_messages` runs once for each model call. The last two steps are done by `stream_turn`, and the first by the constructors `ShoppingAgent.__init__` and `MerchantAgent.__init__`, which are in the `orchestrator.py` file of each role's `runtime-messages-api`.